**Q: What can I tune about the profile read grant when installing srt on Windows from code?**

In Anthropic Sandbox Runtime (srt) on Windows (alpha), this grant makes profile tool directories readable to sandboxed commands, and `installWindowsSandboxAsync()` takes options for it:

```typescript
const r = await installWindowsSandboxAsync({
  srtWin,
  profileExclude: ['.myapp'], // extra paths to keep unreadable
  onProfileGrantProgress: line => console.error(line), // "12/57 top-level item(s) done"
  profileGrantTimeoutMs: 30 * 60_000, // the default
})
```

`profileInclude` (`--profile-include <path>`, repeatable) adds readable directories. `onProfileGrantStart` receives one line, from `windowsProfileGrantNotice()`, describing what is about to become readable. The timeout defaults to 30 minutes.

Setting `skipProfileGrant: true` (`windows-install --skip-profile-grant`) installs without the grant. Sessions still run, but nothing in the profile is readable beyond `filesystem.allowRead`.